**What if a lower Claude tier outscores a higher one at equal effort?**

No measured pair of tiers showed that outcome, but a given workload might. If it happens, a cost search that skips cells of the model × effort grid will skip the wrong ones, because its pruning counts on more capable tiers scoring higher at the same effort. Catching such mis-pruning is part of the job of the registered confirm run. Write the expectation into the plan explicitly: it is the staircase walk's load-bearing assumption.